**Q: Basic Money says "Anthropic verified" in the Claude marketplace. So Anthropic built it?**

No, the listing credits a different maker. Basic Money, the Claude marketplace plugin whose listing says it turns bank, card and brokerage statements into spreadsheets, is shown as made by system operator. The "Anthropic verified" mark that you noticed is real and does appear on the listing at claude.com/marketplace/plugins/basic-money, but it is a separate item from the maker credit. The page carries both labels: "Anthropic verified" beside the plugin's name and description, and "Made by system operator" as the line naming who made it.